# Pull request review: deleting our hand-written MCP adapters in Python

The pull request adds three adapter functions that map Model Context Protocol (MCP) tools and resources onto Claude API shapes. I'm requesting changes, because the Anthropic Python SDK already provides these conversions as client-side MCP helpers. One import covers all four:

```python
from anthropic.lib.tools.mcp import (
    async_mcp_tool,
    mcp_message,
    mcp_resource_to_content,
    mcp_resource_to_file,
)
```

**Tool adapter.** Replace it with `async_mcp_tool(tool, mcp_client)`, which converts an MCP tool to a Claude API tool for the beta tool runner. The runner handles tool execution automatically. Here `client` is an `AsyncAnthropic()` instance and `mcp_client` is our initialized MCP `ClientSession`:

```python
tools_result = await mcp_client.list_tools()
runner = client.beta.messages.tool_runner(
    model="claude-opus-5-6",
    max_tokens=1024,
    messages=[{"role": "user", "content": "List the open build jobs."}],
    tools=[async_mcp_tool(tool, mcp_client) for tool in tools_result.tools],
)
final_message = await runner.until_done()
```

**Resource adapters.** Use `mcp_resource_to_content(resource)` where the resource goes into a message as a content block, and `mcp_resource_to_file(resource)` where it needs to be a file object for upload.

**Sibling services.** Their tool adapters can go too:

- TypeScript: `mcpTools(tools, mcpClient)` with `client.beta.messages.toolRunner()`
- Java: `BetaMcp.mcpTools(tools, mcpClient)` with `client.beta().messages().toolRunner()`
- Go: `mcp.NewBetaTools(tools, session)` with `client.Beta.Messages.NewToolRunner()`
- C#: `BetaMcp.ListToolsAsync(mcpClient)` with `client.Beta.Messages.ToolRunner()`
- PHP: `BetaMcp::tools($tools, $mcp)` with `$client->beta->messages->toolRunner()`
- Ruby: `Anthropic::Mcp.tools(tools, mcp_client)`